A design choice that looks like a mistake to an outsider may be a trade-off made on purpose, a response to a constraint, or the result of a deadline. Someone checking a colleague's test suite for a Claude application seldom knows which, because the builder nearly always holds background that the checker does not. For that reason the write-up points to items that deserve another look and passes no grade on the author. This is the intended role of an eval audit report.